A developer who builds a back end that checks or unlinks linked-billing customers should allow for endpoints, parameters and behavior that may be different later, and shouldn't assume the software is ready for production. The reason is its status: these tasks belong to Claude Platform OAuth, which Anthropic offers as a Beta Service, meaning prerelease software governed by the Service Specific Terms and the developer's agreement with Anthropic.